On a slide about museum attendance, a development officer wants one number to stand out strongly and a few supporting elements to look softer. She has two blue-green shades available and isn't sure which does which job.

Her deck uses the Ocean Depths theme from Anthropic's theme-factory skill, found in the anthropics/skills GitHub repository. Ocean Depths defines two accent colors, meaning colors used alongside the background and text colors, and gives each a separate purpose.

Teal, `#2d8b8b`, is the accent for highlights and emphasis. The attendance figure that she wants noticed gets this color.

Seafoam, `#a8dadc`, is the secondary accent, meant for lighter elements. It goes on the softer supporting pieces around the figure.

The order follows the theme's file, ocean-depths.md: emphasis takes Teal, and lighter elements take Seafoam.